A stored Claude Tag value that Terraform clears is gone for good, and the channel or workspace falls back to inheriting that setting. This happens to whichever of `enabled`, `instructions`, `model`, `environment_id`, and `guest_policy` your configuration doesn't declare. Direct calls to the beta Claude Tag API, which only Claude Enterprise organizations can use, behave differently and keep omitted settings as they are. The argument that governs this on the Anthropic provider's channel and workspace resources is the required `settings`, and applying `settings = {}` empties all five.